**Approving, declining, or reconsidering an API key in Claude Code**

An interactive Claude Code session that finds `ANTHROPIC_API_KEY` in the environment prompts a single time for approval, then keeps the choice for later. Runs with `-p`, the non-interactive mode, always use the key if it's present. To reverse an interactive approval or refusal, make sure the variable is still set, since the control is hidden otherwise, then open `/config` and flip "Use custom API key".